**Claude Approvals policies and billed reviews when Code Review is off**

A Claude Approvals policy, a policy file in a repository, can start billed reviews even when Claude Code Review is switched off. This holds with a repository's **Code review** switch off, and also with the switch under **Review** off in **Organization settings > Claude Ship** on claude.ai. There are two ways to stop these reviews: change the policy, or turn off Approvals. Code Review's spend limit applies to them.